The MCP Inspector web client can import servers, so catalog entries (the `mcpServers` items in the Inspector's server list file) need not be written by hand. It imports an existing client config from Claude Desktop, Cursor, Cline or VS Code. It also imports a registry `server.json`, and it can import a server from that server's Server Card.